The event-following function paired with the Go SDK's session tool runner, called `followSession` here, carries two obligations in Claude Managed Agents. It is the code that sends the `user.message` event, and it has to reconnect until the turn is over. The second obligation comes from how the pieces are wired: the runner, which executes allowed custom tool calls, stops when `followSession` returns. You write this function yourself.

```go
runCtx, stop := context.WithCancel(ctx)
go func() {
    defer stop() // cancels the runner's context when followSession returns
    followSession(runCtx)
}()
```